In Claude Managed Agents, `rescheduling` is the session status that follows a retryable error. A session in this state is being scheduled or rescheduled and is ready to be picked up by the orchestration system. The next step in the lifecycle is `running`, the status in which the agent is actively doing work:

```
rescheduling -> running <-> idle -> terminated
```